Creating a campaign, assigning a template to a campaign message and getting a campaign report each have a matching tool name in one Claude marketplace plugin: `create_campaign`, `assign_template_to_campaign_message` and `get_campaign_report`. Two more tools, `get_campaigns` and `get_campaign`, are named for getting campaigns. Together these five are the campaign tools among the 24 listed for the Klaviyo plugin.